Claude for PowerPoint comes with two review practices for safe and effective use. Users should always review Claude's changes before finalizing their work, and they should verify that outputs match their organization's brand guidelines. The add-in aims to maintain template compliance without introducing off-brand elements, and the user's check is still expected.